Mireille runs IT for a chain of garden centers. Staff ask Claude questions about stock, but Claude has no way to check inventory, so employees look up the counts and paste them in by hand. She wants Claude to be able to do that check itself, without anyone telling it when.

What she is describing is a new capability that Claude uses autonomously. On a Model Context Protocol (MCP) server, the primitive for that is a tool: a function that Claude decides to call. The other two primitives fit different needs. Resources are fetched when application code decides, and prompts run when a user triggers them.

Mireille should ask her developer to offer the inventory check as an MCP tool. Claude then picks the moments to call it and uses the results to finish the task.